**Q: I review a lot of these triage memos and I like to know where each cite came from. How does the claude-for-legal demand skill mark that?**

The `/demand-received` skill in the litigation-legal plugin tells Claude to tag every citation in the triage with its origin. Citations from a legal research connector get `[Westlaw]`, `[CourtListener]`, `[Trellis]`, `[Descrybe]` or the MCP tool name. Web results get `[web search — verify]`, citations recalled from training data get `[model knowledge — verify]`, and those supplied in the demand itself get `[user provided]`. This covers the sender's authorities, the rationales for response options and any research pulled for the merit assessment. Check the ones tagged `verify` first, since the skill says they carry higher fabrication risk. The tags are never to be stripped or collapsed.